Two Workspaces in Kwame's Terraform output show different destinations for retained safeguards data, and he has to explain the difference at a data team meeting. The values come from `safeguards_storage`, part of `inference_data_privacy` in the `anthropic_beta_workspaces` data source of the public-beta Anthropic Terraform provider, read only when `efs-2026-10-01` is in `betas`. It describes where the data that Anthropic's safeguards systems retain for a Workspace goes.

The first Workspace shows `external`, so its data is sent to the External Storage named by the nested `external_storage_id`. The second shows `internal`, which means no External Storage. Its data goes to Anthropic's storage or, on a cloud provider's platform, to that provider's storage. Kwame therefore checks which platform the second Workspace is on before naming the destination, and he mentions that a recent change may not have taken effect yet.